`sessions.create()` in Claude Managed Agents (beta) has no field for outcomes, the rubric-graded goals that a session can work toward. You create a normal session and then send it a `user.define_outcome` event. In the Python SDK:

```python
session = client.beta.sessions.create(
    agent=AGENT_ID,
    environment_id=ENVIRONMENT_ID,
)
client.beta.sessions.events.send(
    session_id=session.id,
    events=[{
        "type": "user.define_outcome",
        "description": "Build a DCF model for Costco in .xlsx",
        "rubric": {"type": "text", "content": RUBRIC_MD},
    }],
)
```

`RUBRIC_MD` holds the Markdown criteria.